`forceLoginMethod`, `forceLoginOrgUUID`, `allowedProviders`, and `cleanupPeriodDays` are the four managed settings keys recommended as a starting point for running Claude Code under the Claude Enterprise HIPAA configuration. They direct sign-in, block cloud providers and gateways, and set local data retention, but they don't block everything. Even with all four deployed, some sessions can still run without the HIPAA configuration, including Claude Console sign-ins and federation credentials. If the organization also uses server-managed settings, an Owner should add the same keys there.